**`exclude_tools: ["memory"]` in the Claude API clearing config**

`exclude_tools` is a setting of tool-result clearing, the Claude API feature that drops old tool results from context. Setting it to `["memory"]` prevents the memory tool's reads and writes from being cleared. Without it, the agent could lose track of what it just saved. The memory tool docs explicitly recommend it when layering the two features. This Python edit, with demonstration values, comes from a Claude Cookbook run using the betas `context-management-2025-06-27` and `compact-2026-01-12`:

```python
{
    "type": "clear_tool_uses_20250919",
    "trigger": {"type": "input_tokens", "value": 200_000},
    "keep": {"type": "tool_uses", "value": 6},
    "clear_at_least": {"type": "input_tokens", "value": 30_000},
    "exclude_tools": ["memory"],
}
```